# Help desk questions: Claude Desktop updates on managed Macs

These answers cover Claude Desktop on macOS in third-party (3P) deployments.

**Can someone without admin rights receive automatic updates?**
Yes, when the Mac's copy was installed from the `.pkg` of Claude Desktop 7.37095.0 or later; a standard account then updates with no administrator prompt. macOS can still ask on Macs that several people use, and on Macs with a bootstrap server or the admin console before the app has fetched that configuration for the user.

**A standard user on a single-user Mac is asked for an administrator's name and password at update time. What should we check?**
Look at how the app was installed. A copy from a `.pkg` before 7.37095.0 causes the prompt, as does a copy in `/Applications` that came from the `.dmg`. Deploy the `.pkg` of 7.37095.0 or later, making sure it is at least as new as the app already on the Mac.

**A new hire saw the prompt before ever signing in, on a Mac with a current `.pkg` install. Why?**
If the Mac takes its configuration from a bootstrap server or the admin console, macOS can ask a standard user until Claude Desktop has downloaded that configuration one time for that user.

**We pushed a new version ourselves, and now new windows fail although the existing one works.**
The install landed while Claude Desktop was running. New windows and some features may fail until the person quits and reopens the app, or clicks **Relaunch to update** in the sidebar where it shows. For future rollouts, install while the app isn't running, or ask people to relaunch soon after the install.